**Before and after: repairing progress output from an async export job (Claude Messages API)**

With async tools on the Claude Messages API, a slow call first gets a `tool_result` with `"status": "running"`. A progress update is another such block: it reuses the call's `tool_use_id`, keeps `status` at `"running"`, and carries new output so Claude sees it before the work ends. The three repairs below come from an `export_tables` tool.

**Repair 1: one request per log line**

Before, each exported table triggered its own update. Every update costs a request and a response from Claude. After, the application buffers whatever arrives between requests and sends a single block:

```json
{
  "type": "tool_result",
  "tool_use_id": "toolu_07",
  "content": "Job 31: still running, 6 of 10 tables done.\norders exported\nERROR invoices: timeout",
  "status": "running"
}
```

**Repair 2: a growing log**

Before, each update repeated the whole log from the first line and never said whether the export was over. After, `content` holds three things, as in the block above: the job ID, a statement that the work is still running, and the output not yet sent. The job ID is the only part that repeats.

**Repair 3: a silent ending**

The last log line went out in a progress update, so the application had nothing new when the job exited. Before, it closed the call this way:

```json
{"type": "tool_result", "tool_use_id": "toolu_07", "status": "completed"}
```

The API accepts that block, but Claude might call the `wait` tool expecting more output. After, the final result says something short and needs no `status`:

```json
{"type": "tool_result", "tool_use_id": "toolu_07", "content": "Job 31 has finished."}
```

Output that shows up after the final result is dropped.